The code map template of the playground skill, part of Anthropic's Playground plugin, draws a codebase's architecture diagram on an SVG canvas. Users click a component on that canvas to attach a comment, and each comment becomes part of the prompt that the playground generates for copying back into Claude. Two kinds of filter, one for layers and one for connection types, let users narrow the view to specific parts of the system.